**Which role carries a failed editor command back to the model?**

*Experienced with REST APIs, new to tool use. When my code can't carry out a `str_replace_based_edit_tool` command, do I append an assistant message saying so?*

Use a `user` message. The text editor tool on the Claude API (`text_editor_20250728` for Claude 4 and later models) is client-side, so your application runs each command and reports the outcome. For a failure, send a `tool_result` block whose `tool_use_id` matches the `id` of Claude's `tool_use` block. Put the error message in `content` and set `"is_error": true`:

```json
{
  "role": "user",
  "content": [
    {
      "type": "tool_result",
      "tool_use_id": "toolu_01A09q90qw90lq917835lq9",
      "content": "Error: Permission denied. Cannot write to file.",
      "is_error": true
    }
  ]
}
```

The same shape covers missing files, failed replacements and permission problems. Only the message text changes.